A graduate in his first month on an audit team has been told to test payroll controls. His instinct is to start pulling pay records immediately, but he is unsure what comes first.

The sox-testing skill in Anthropic's Finance & Accounting plugin (repository anthropics/knowledge-work-plugins) lays out an order for SOX 404 testing of internal controls over financial reporting. The first four steps of its workflow are to identify the controls to test, determine the sample size, generate the sample selection, and create a testing workpaper for each control.

Pulling records belongs to step three. The sample size in step two is calculated from a control's frequency and risk, and both appear in the control matrix from step one. He starts with `/sox payroll 2024-Q4`. Qualified financial professionals should review the workpapers before they are used in audit documentation.